Some results are easier to understand as a map, a network, a 3D view, or an interactive chart than as a moving sequence. All four can be requested from Claude, as alternatives to an animation, by someone who has added Claude Science and is working on a computer. Sharing calls for a review first: the data shown in the visualization is contained in the file, whether the whole chat or just one result gets shared.